**Choosing a command for a research need**

Verifying a claim or statement calls for `/fact-check <claim>`. For a look at a company or product, the matching input is `/competitive-analysis <company>`, and for trends in an industry it is `/market-trends <industry>`. Focused research on any topic begins with `/research <topic>`. When findings have accumulated and you want an overview of all of them, type `/summarize`. Together these make up the five slash commands of the Multi-Agent Research System, the Claude Agent SDK's Python demo named `research-agent` in the `anthropics/claude-agent-sdk-demos` repository.